**The `"Agent(fork)"` deny rule in Claude Code**

`"Agent(fork)"` is a deny rule that stops Claude from starting forks in Claude Code. Add it to `permissions.deny` in your settings:

```json
{
  "permissions": {
    "deny": ["Agent(fork)"]
  }
}
```

A fork is a subagent that inherits the full conversation. The rule stops forks only and leaves fork mode on. In interactive terminal, VS Code, or desktop sessions on your machine, Claude therefore still can't wait for a subagent other than `web-fetch`, a limit that holds while fork mode is on.